**`agent_toolset_20260401` with and without `configs`**

`agent_toolset_20260401` is the tool type that all three specialist subagents use in the Claude Cookbook multiagent recipe for Claude Managed Agents (beta). It appears in two forms in the Python code. For the web-research subagent, the entry carries a `configs` list naming `web_search` and `web_fetch`. For the subagents that read files, the case-study picker and the pricing modeler, the entry has only `type`.

```python
# web researcher
tools=[{"type": "agent_toolset_20260401",
        "configs": [{"name": "web_search"}, {"name": "web_fetch"}]}]

# file-reading specialists
tools=[{"type": "agent_toolset_20260401"}]
```